Streamable HTTP is the transport that an MCP server must use when it's reached through an MCP tunnel in Claude Enterprise. Transport is only one condition of three. The server also has to require OAuth, and it has to fit the limits for MCP servers. Check each server against all three conditions as part of the prerequisites for setting up the tunnel with Docker Compose.